Each quarter, an operations director has to charge Claude's Slack costs back to departments. So far he has been estimating by counting who posts most in a few mixed channels.

Claude Tag, Claude working in Slack for Team and Enterprise organizations, shows spend per channel and not per user. The simplest fix is structural: arrange channels so each maps to one team. The per-channel breakdown on the Usage page then reads as a per-team report, and per-channel limits act as team budgets.

If he needs figures by person and his company is on an Enterprise plan, he can pull per-user rows from the Analytics API's cost endpoint, grouped by `claude_tag_user_id`. One gap remains in the channel view: one-to-one DMs from members without a connected Claude account count toward the organization-wide limit but don't appear in the per-channel breakdown.